# Review: team onboarding notes for Claude Code plugins

**Under review:** a setup note telling new teammates to register the team's plugin marketplace, the catalog Claude Code installs plugins from. The draft says to add the repository by its `https://github.com/` URL. Each teammate's user settings already declare the same marketplace name under `extraKnownMarketplaces`, with this `source` object:

```json
{ "source": "github", "repo": "acme-corp/claude-plugins", "ref": "v1.2.0" }
```

**Comment 1: the URL form won't match.** Claude Code treats a source as matching its declaration only when the type and every field value are identical. It records an `https://github.com/` URL as a `git` source, which differs from this `github` entry.

**Comment 2: the `ref` is required too.** Switching to `acme-corp/claude-plugins` alone still fails, because an entry that sets a `ref` you didn't pass counts as different. For teammates whose `/plugin marketplace list` doesn't already show the name, the note should give the source as the entry writes it:

```text
/plugin marketplace add acme-corp/claude-plugins#v1.2.0
```

**Comment 3: quote both wordings of the error.** From v2.1.287 the message is `Cannot add marketplace "<name>": its source doesn't match its extraKnownMarketplaces entry in user or managed settings`. Before v2.1.287 it read `Cannot add marketplace "<name>": its network source differs from the one declared for it in settings (kind, target, or a fetch-shaping field such as headers / ref / path / sparsePaths)`.

**Comment 4: explain the empty state.** `No plugins yet` on the **Discover** tab of `/plugin`, or `No marketplaces configured` from `claude plugin marketplace list`, means no marketplace is registered. Running `/plugin marketplace add anthropics/claude-plugins-official` in a session adds the official marketplace, after which **Discover** shows its plugins.